**Q: I've got a hard problem that needs careful reasoning, but nothing about it depends on current events. Which of Claude's features should I reach for?**

Extended thinking is the one to use. It is Claude's best option for complex reasoning tasks that don't require recent information from the web, and it lets Claude explore multiple angles before reaching a conclusion. A mathematical problem or a bug in your code is a good example.

The condition about recent information matters. If the answer depends on something up to date, such as news headlines, Claude's web search suits a simple factual query, and its research feature suits comprehensive information gathering across many sources.